Intuit appears in Anthropic's customer case studies with a short profile. The industry is given as financial services, the company size as large, and the location as North America. The Anthropic product listed for Intuit is the Claude Platform. The case study itself covers Claude-powered federal tax explanations for customers of TurboTax, Intuit's flagship product.